Before approving next quarter's budget, a finance analyst asks how much extra output the company's screen-driving agent would consume at its top reasoning setting, and whether an upgrade from Claude Opus 4.6 would raise usage. Anthropic's May 13, 2026 computer use article reported tests of each effort level (the setting that controls thinking depth) on end-to-end UI automation tasks spanning desktop applications, browsers, and multi-application workflows. Claude Opus 4.7 at high effort came close to the highest task success rate using roughly half the output tokens of max. Max used more tokens and gave the best score. On the upgrade question, Opus 4.7 at low, medium and high effort used approximately the same amount of tokens as Opus 4.6 while improving the score on the OSWorld benchmark. These figures come from Anthropic's internal testing.